**Quick way to tell which Claude Code design my VS Code window is using?**

Type `/` in the prompt box of the Claude Code chat panel and look through the entries. When **Turn off new look** is among them, that VS Code window has the New Look design on.

New Look is a setting of the Claude Code VS Code extension, `claudeCode.newLook`, which changes how the chat panel and the sessions list are designed. The `/` check reports on the particular window you type it in. That matters after you change the setting, because each open window needs **Developer: Reload Window** from the Command Palette before it shows the design you picked.